**Q: How can people get into our Claude organization on their own, and does an admin always approve them?**

Three Booleans from the Compliance API endpoint `GET /v1/compliance/organizations/{organization_id}/settings` help answer this.

`discoverability_enabled` (admin setting "Discoverable", in the list of domains) reports whether people can find the organization by their email domain and either join or ask to join. The eligible domains are in `discoverable_domains`.

`invite_link_enabled` (admin setting "Invite link") reports whether people can join with an invite link.

`join_request_auto_approval_enabled` (admin setting "New member approval") reports whether people can join without an admin's approval when a member invites them or when they find the organization. True means approval is skipped in those cases, despite how the admin label reads.